**Giving a Slack channel a connector it lacks in Claude Tag**

An admin who wants Claude Tag to use a connected service in a Slack channel that can't reach it has two routes. One works at the workspace level: find the channel's workspace and choose the credential in its **Access** column. The other adds only the channel, using **Add place**. Either change is followed by **Save changes**. Both controls sit under **Assign access** on the connector's page, which opens from **Claude's access** > **Claude's connectors** at `claude.ai/admin-settings/claude-tag`. When the connector belongs to a bundle, the channel goes on that bundle's **Where it applies** list instead.